**Preparing `ANTHROPIC_IDENTITY_TOKEN`**

`ANTHROPIC_IDENTITY_TOKEN` supplies the MCP tunnel setup component with an OIDC JWT from the identity provider of the host it runs on. It belongs to the programmatic-access flow for MCP tunnels on Claude Platform (research preview), which uses Workload Identity Federation. Producing the value takes three actions: register the issuer, set the subject on the federation rule, and mint the token. One constraint links the token to the rule, namely that the audience requested at minting has to match the audience on the rule.